Summer is the only busy season for a camp-registration helper, which calls `claude-sonnet-5` and `claude-opus-5` on the Claude API and has experiments on `claude-fable-5` and `claude-mythos-5`. The developer wants to know whether summer 2027 is safe.

All four models are Active, with no deprecation date, but their tentative retirement dates fall in June and July. `claude-fable-5` and `claude-mythos-5` retire not sooner than June 9, 2027, `claude-sonnet-5` not sooner than June 30, 2027, and `claude-opus-5` not sooner than July 24, 2027. "Not sooner than" marks the earliest possible date, not a confirmed one, and publicly released models get at least 60 days' notice.

The developer schedules tests on newer models for spring. The dates apply to Anthropic-operated platforms; Amazon Bedrock and Claude Models on Google Cloud (Google managed) keep their own schedules.